**Successful token response to a workload authorization grant**

The token response is the JSON that an OAuth authorization server returns after a Claude Managed Agents workload authorization grant passes verification. The grant is a short-lived JWT from Anthropic that identifies an agent and its organization; the feature is in beta and available by request. An example response has four fields:

```json
{
  "access_token": "eyJhbGciOiJSUzI1NiIs...",
  "token_type": "Bearer",
  "expires_in": 300,
  "scope": "tickets:read"
}
```

It carries the access token, the `Bearer` type, the lifetime and the scope.